**Q: Can I see in the Compliance API when someone links their GitHub or Slack account, and when they unlink it?**

Yes. The Claude Compliance API activity feed, `GET /v1/compliance/activities`, has a pair of activity types for this. `integration_user_connected` is recorded when a user connects to an integration, and `integration_user_disconnected` is recorded when a user disconnects from one. To tell which service was involved, read `integration_type`. Example values are "github", "gdrive", "slack", and "mcp" for a remote MCP (Model Context Protocol) server. The field is optional and can be null, so your parser should cope with it being missing. You can request only these two types:

```
GET /v1/compliance/activities?activity_types[]=integration_user_connected&activity_types[]=integration_user_disconnected
```